Small business owners on Anthropic's Claude SMB Tour lacked the resources and community needed to adopt AI at scale, and Anthropic said it could not meet that need alone. Its response was a program to spread Claude workshops to small and medium-sized business communities nationwide in the U.S. As announced in September 2026, two opening sessions in New York City and San Francisco would equip community and AI partner organizations to teach hands-on learning and AI fluency best practices inspired by Anthropic's SMB-focused course. The initiative is the Claude SMB Trainer Program.